**We sign all internal TLS certs ourselves. What does self-hosted Claude Managed Agents need from us to accept one on an MCP host?**

It needs the certificate of the authority that did the signing. Save your certificate authority's certificate as `ca.pem` and give that file to the self-hosted server. On a Kubernetes install it goes in a ConfigMap. On a Docker Compose install it goes in the file that `SSL_CERT_FILE` names.

The sequence matters. Hand over `ca.pem` first. Only after that, allow the Model Context Protocol (MCP) host by adding it to `mcp.allowed_hostnames` in the settings file, and apply that change.